A TypeScript project that still sends the `files-api-2025-04-14` beta header when working with files on the Claude API is using the older approach. The Files API has left beta, and the header can be dropped. The version to check first is the SDK's: `@anthropic-ai/sdk` must be at 0.119.0 or newer. With that version installed, file calls such as the one below go through `client.files` and carry no beta header.

```typescript
await client.files.delete("file_011CNha8iCJcU1wXNR6q4V8w");
```